The Claude Cookbook recipe "Using Haiku as a sub-agent" (published March 13, 2024) gives each Claude Haiku 5.5 sub-agent, a model call that handles one piece of a larger job, a single Apple earnings PDF converted to page images. In the recipe's sample output, each sub-agent answers with a Markdown report in numbered sections: Document Identification, Total Net Sales for the Quarter, Net Sales by Category, Net Sales by Reportable Segment, Key Contributors to Changes in Net Sales, and Supplementary Context. The recipe's code is Python and uses the model name `claude-haiku-5-5`.